The FINALIZE BRIEF of `/math-proof:siege`, a skill in the math-proof Claude Code plugin, fixes the structure of the final `proof.md`. The document states the problem's answer and gives the complete argument. A short "Status" section follows, saying plainly whether the main claim is fully proved and listing anything that remains a gap, and then a short "Other routes" section. The judge sub-agent is told to be honest about gaps, because "a clearly-marked gap is worth more than a papered-over one."